For automation that runs against a Claude Enterprise organization, the credential question has one answer across several APIs. Calls to the Admin API, calls to the Compliance API, and calls to any other API listed on the Enterprise Admin API key scopes page all authenticate with an Enterprise Admin API key. Claude Console organizations differ: there, a program uses a Console Admin API key or a token with the `org:admin` scope.